A model can require a newer Claude Code release than the one your self-hosted runners launch sessions with. In that case the API rejects the request, and the turn in claude.ai/code fails with `This model needs a newer version of Claude Code`. Switching to another model inside the session is the interim workaround for developers. The fix is to move the runners to at least the version the message asks for. Self-hosted environments are a public beta for Team and Enterprise plans.